**Q: I added `cloud_recording:read:list_user_recordings` to my Zoom app, so that should cover both of the recording tools in Zoom MCP, yes?**

No, that scope is listed for only one of them. In the OAuth setup guide of the partner-built Zoom plugin (in Anthropic's knowledge-work-plugins repository), each recording tool has its own scope, which is a permission added to the Zoom app:

- The `recordings_list` tool needs `cloud_recording:read:list_user_recordings`, which Zoom labels "Lists all cloud recordings for a user."
- The `get_recording_resource` tool needs `cloud_recording:read:content`, the scope for reading recording content.

To use both tools, add both scopes. Each is among the 7 scopes recommended as the minimum for the main Zoom MCP connector.